A customer and an agent in Zoom Cobrowse should not share one token. The server that creates JWTs from the SDK key and SDK secret is meant to produce one token for the customer role and a different one for the agent role. That per-role separation is prescribed by the JWT authentication guide for the Cobrowse SDK, found in the partner-built Zoom plugin for Claude in the anthropics/knowledge-work-plugins GitHub repository.